**A small compaction count does not mean a small context**

When the beta Messages API compacts a context, a server-side request summarizes it, and the resulting `compaction` entry reports that request's tokens alone. A few thousand tokens can stand for a closed context of ~200k, and they are not part of top-level `usage`. With the default input-token trigger of 150,000 tokens (unless configured otherwise), the closed context had hit that threshold or passed it by the final iteration's output and tool results. For the context window size, skip `compaction` entries wherever they fall, including last place, and read the final `message` entry in `usage.iterations`.